**Progress line, Stop and summary in an MCP Inspector web load test**

The progress line of a load test in the MCP Inspector web client shows the calls made so far and the latest p50 and p99 latency percentiles. **Stop** ends the run early. Once the run is over, the summary renders as tables: an overview of counts and rates, then latency percentiles for successful and failed calls. Warm-up, steps, stages and error messages are included when the run has them. The fields match the ones that the command line reports.